Raw metrics from an AI pilot have to be turned into insights that people can act on. Each week, a dashboard should show how adoption is trending (growth in customer service adoption from one week to the next, for instance), point out which segments of users are struggling, and raise any problems with quality. Anthropic's Enterprise AI Transformation Guide assigns this work to regular stakeholder reviews and weekly dashboards within its suggested cadence for reviewing pilots.